**Q: Our single Claude Platform org handles both our engineers' coding help and our public product. The Verification Portal wants one answer for Enterprise Frontier Safeguards. Which do I choose?**

Choose **Customer use**, the option for organizations whose product or service is used by people outside the business. It's the right answer whenever one organization has both uses while getting Enterprise Frontier Safeguards (in beta).

The portal can then create a separate **Internal use** organization for you, or link one. In both cases it links the two organizations, and you can't undo that link. After that, move the internal traffic, such as your engineers' coding help, to the **Internal use** organization.